`ZoomVideoSDKSubscribeFailReason` is the enum that the `onVideoCanvasSubscribeFail` callback reports in the Zoom Video SDK for Windows when a subscription to a video canvas fails. The Windows API reference of the partner-built Zoom plugin, kept in the anthropics/knowledge-work-plugins repository, gives it seven values numbered 0 through 6:

```cpp
enum ZoomVideoSDKSubscribeFailReason {
    ZoomVideoSDKSubscribeFailReason_None = 0,
    ZoomVideoSDKSubscribeFailReason_HasSubscribe1080POr720P = 1,
    ZoomVideoSDKSubscribeFailReason_HasSubscribeTwo720P = 2,
    ZoomVideoSDKSubscribeFailReason_HasSubscribeExceededLimit = 3,
    ZoomVideoSDKSubscribeFailReason_HasSubscribeTwoShare = 4,
    ZoomVideoSDKSubscribeFailReason_HasSubscribeVideo1080POr720PAndOneShare = 5,
    ZoomVideoSDKSubscribeFailReason_TooFrequentCall = 6
};
```